Devon manages his consultancy's Claude organization on a Team plan. Colleagues have started using Claude inside Google Slides, and he is hunting for a second settings screen where he can choose which models and tools show up there.

He doesn't need one. Claude for Google Workspace (the beta sidebar for Google Docs, Sheets, and Slides, on Pro, Max, Ultra, Team, and Enterprise plans) inherits its settings from the Claude organization. Claude admins control which connectors, skills, and models are available to members, and the sidebar follows those choices. A consultant picks a model from the model selector at the bottom of the sidebar, which offers the same models available to their plan in Claude. Connectors that the organization has enabled appear in the sidebar's + menu, and new ones are added at claude.ai.